**Marking an MCP result as final**

To signal that a request finished successfully and that the result holds the final content, a Model Context Protocol (MCP) server on version 2026-07-28 uses the value `"complete"`. It is one of two literals that the schema names, the other being `"input_required"`, and the union also admits any `string`. These values belong to the type called `ResultType`, which tells a client how to parse a result.